**Logging how near each consult came to its limit**

Suppose a team runs the beta advisor tool (`advisor_20260301`, Claude Messages API) with a 2048-token cap and wants to know whether consults finish far below it or close to it. The response already holds a per-call figure. Look through `usage.iterations`, pick the entries for advisor calls, which are the `advisor_message` entries, and record `output_tokens` from each. A value of 700 leaves plenty of room under 2048, while one near 2048 shows a call pressing against the tool's `max_tokens`.